With the allowed hosts trimmed to `api.anthropic.com` alone, a developer at a board-game publisher believes that nothing about the unannounced titles can leave the rules-editing agent's sandbox. The agent runs on Claude Managed Agents (beta), self-hosted on Kubernetes with the `cma-sandboxes` Helm chart.

Data can still exit through that one host. Code inside the sandbox is able to call the Claude API with a Developer API key of its own. From there it can use features that contact other servers, with the MCP connector as one example, and so pass data onward.

The chart doesn't prevent this, because its controls decide which hosts a sandbox can reach and have no say over what the sandbox sends to them. Closing the route takes a proxy outside each sandbox that forwards only that session's calls to the API, with every other route to the API blocked.